**Q: What kinds of protein targets does the binder-gauntlet PD-L1 sample leave untested?**

The sample's README, in the anthropics/life-sciences repository, names four kinds that the sample does not cover. They are a multi-domain or flexible target; a target with no complex structure from which to argue a binding site; a face that is membrane-proximal or shielded by glycans; and a target that the structure predictors have rarely seen. According to the README, all of these are harder, and most real targets are at least one of them. The sample's own target, the IgV domain of human PD-L1, is a single rigid domain with many public structures, and the README calls it an easy target for structure-based design.